**Q: Our org is on the Claude Code + Cowork HIPAA configuration. I was sure auto mode wasn't the default for us, yet my VS Code session opened in it. Is something misconfigured?**

Probably not. Claude Code 2.1.326 (November 16, 2026) changed terminal and VS Code sessions in organizations with the Claude Code + Cowork HIPAA configuration to start in auto mode by default. The `disableAutoMode` setting turns it off.

That release also changed how auto mode vets what Claude does for these organizations. On a direct Anthropic API connection, the server-side classifier began checking actions, the same as it does for other organizations. Run `claude --version` to see whether your installation is 2.1.326 or later.